**Our ticket classifier on Haiku 4.5 seeds the assistant turn so the label comes out first with no chatty intro. Moving to Sonnet 5.6, what does that job now?**

Seeding the last assistant turn is prefill, and Claude Sonnet 5.6 returns a 400 for it. Your prefill did two things, and each has its own replacement.

For output format, use structured outputs, where the response follows a schema that you supply. Update your schema keywords and response handling as part of that move. Because your task is classification, you can instead use tools with enum fields that hold your labels.

To skip the preamble, ask for a direct answer in the system prompt.